**Skills from an admin or shipped with the agent**

An admin may deploy skills for a whole organization, and a developer may ship skills as part of the agent. Neither case is a project-level or user-level skill. An agent that supports Agent Skills can treat them as further scopes, meaning extra levels at which skills are discovered. There is no single correct list of scopes, because the choice follows from how the agent is deployed.